**`ClaudeSDKClient` inside a guarded run function (Claude Agent SDK, Python)**

`ClaudeSDKClient` sits between two plain functions when a guarded OpenAI Agents SDK agent is ported to the Claude Agent SDK. The input check runs first, and a rejection ends the run before any client opens. Otherwise the client sends the message and collects events, and the output check inspects `messages[-1].result or ""`. A failed output check shows its override message in place of the answer. Here `expense_options` is the `ClaudeAgentOptions` object of an expense-approval agent.

```python
import re
from claude_agent_sdk import ClaudeSDKClient

def has_dollar_amount_check(user_input: str) -> tuple[bool, str | None]:
    if re.search(r"\$\d+", user_input):
        return True, None
    return False, "I need a dollar amount to process this. Please include one (e.g., '$47')."

def has_decision_check(result: str) -> tuple[bool, str | None]:
    # Stem match is intentionally permissive for a demo; tighten for production.
    if re.search(r"\b(approv|flag|review)", result, re.IGNORECASE):
        return True, None
    return False, "I couldn't reach a clear approve/flag decision. Please resubmit."

async def run_claude(msg: str, expense_options) -> None:
    allowed, rejection = has_dollar_amount_check(msg)
    if not allowed:
        print(rejection)
        return
    messages = []
    async with ClaudeSDKClient(options=expense_options) as client:
        await client.query(msg)
        async for event in client.receive_response():
            messages.append(event)
    final = messages[-1].result
    ok, override = has_decision_check(final or "")
    if not ok:
        print(override)
        return
    print(final)
```